**The format and environment of a Zoom Bot JID**

A valid Zoom Bot JID, which identifies a Team Chat bot, consists of an ID followed by `@xmpp.zoom.us`, as in `v1abc123xyz@xmpp.zoom.us`. During testing, the Development Bot JID is the one to use, and the Account ID must belong to the same account as the bot. A malformed JID or a mismatched environment explains the symptom that the Zoom plugin's Team Chat troubleshooting guide, in Anthropic's knowledge-work-plugins repository, titles "Bot JID appears but messages not sending".